**Stopping the small background fetches behind icons and previews**

A network administrator at a logistics firm is trimming the firewall rules for laptops that run Claude Desktop on third-party (3P) against Amazon Bedrock. She would rather switch off the requests for little logos and embedded previews than keep track of their hosts.

Those requests belong to the category called non-essential services. It includes the icons for connectors and websites shown in the UI, the sandboxed iframe that renders interactive artifact previews, and the sandboxed iframes that render MCP Apps, the interactive widgets that connectors can display.

One managed-configuration key covers them. She sets `disableNonessentialServices` to `true` (the default is `false`), and the app blocks icon, artifact-preview, and MCP App widget fetches. She should warn users that connectors and websites will show generic icons and that connector widgets won't display. Drawings and charts in conversations stay on.